`id_token_signing_alg_values_supported` shows `ES256` and `RS256` in the discovery document for signing in with Claude (beta). The field describes what the service offers overall, and a given app uses just one of the two. ID tokens are signed with ES256 unless the app is switched to RS256 in the Claude Console. Except during such a switch, an app should accept only the algorithm it is set to.